**`fallbacks="default"`**

`fallbacks="default"` is the basic setting for server-side fallback, a beta feature of the Claude Messages API. It tells the API to retry a refused request on whichever model Anthropic recommends for that refusal's category. When a category has no recommended model, the request remains refused. In the Python SDK:

```python
client = anthropic.Anthropic()

response = client.beta.messages.create(
    model="claude-opus-5-6",
    max_tokens=1024,
    fallbacks="default",
    messages=[{"role": "user", "content": "How do I prevent buffer overflows in C?"}],
    betas=["server-side-fallback-2026-07-01"],
)
print(response.model)
```